At a hotel group on a Claude Enterprise plan, the IT administrator has been sending reminders asking staff not to invent their own color and font sets in Claude. Only the brand team is supposed to define those.

Custom roles handle this without reminders. The reusable sets of colors, fonts, and components are design systems in Claude Artifacts, and on Enterprise plans custom roles control who can create them. The administrator opens a role's Capabilities tab and turns Design systems on or off under Artifacts: on for the brand team's role, off for the other custom roles.

The Design systems capability grants creating and editing design systems. A feature's organization setting remains the main switch, so no custom role can grant access to a feature that is off at the organization level.